**Q: I've never called Managed Agents through Bedrock. What does a working curl request for a session's events look like, auth included?**

On Amazon Bedrock, you list a Claude Managed Agents session's events with a request signed by AWS Signature Version 4 (SigV4). It also sends a version header and, because the API is in beta, a beta header:

```bash
curl https://bedrock.$AWS_REGION.amazonaws.com/anthropic/v1/sessions/$SESSION_ID/events \
    -H 'anthropic-version: 2026-10-21' \
    -H 'anthropic-beta: managed-agents-2026-04-01' \
    --aws-sigv4 "aws:amz:$AWS_REGION:bedrock" \
    --user "$AWS_ACCESS_KEY_ID:$AWS_SECRET_ACCESS_KEY" \
    -H "x-amz-security-token: $AWS_SESSION_TOKEN"
```

The `--aws-sigv4` option names your Region and the `bedrock` service, `--user` supplies the AWS access key ID and secret access key, and `x-amz-security-token` carries the session token. A 200 response holds the events in a `data` array, in chronological order by default.